A `400` from the Claude API after you add end-customer attribution can mean that the value you sent is malformed or isn't one the API recognizes. Sending nothing has a different result: the request is simply attributed to no end customer. A third outcome, lost thinking blocks from earlier turns, can follow a mid-conversation change to or from the ID of a `passthrough` user profile, the type for companies that buy API access from you. All three depend on the user profile ID.